Monday morning finds a security analyst facing a long queue of open cases in BigID with time for only a few. He wants the queue sorted so that he knows where to begin.

The `bigid-security-posture` skill, part of the BigID plugin for Claude, triages BigID DSPM security cases, meaning it puts them in order of priority. Its ranking has a fixed top tier: credential exposure goes above everything else. Credentials here means passwords, tokens, keys and secrets, so a case involving an exposed token ranks ahead of a case that involves no credentials. The skill is meant for questions about security posture or DSPM cases, so the analyst's question about his company's security posture is the kind of request it handles.